**Seeing the HTTP layer of a Messages call, beta or not**

To inspect what came back over HTTP from a Messages request, PHP code inserts one extra step into the call chain. Reaching for `withRawResponse()` won't work, as the Claude API PHP SDK has no such method. The step is `->raw`: `$client->messages->raw->create([...])` for regular requests, and `$client->beta->messages->raw` for beta ones, where the betas go under the `'betas'` key of the array.

```php
$response = $client->beta->messages->raw->create([
    'model' => 'claude-opus-5-6',
    'maxTokens' => 1024,
    'messages' => [['role' => 'user', 'content' => 'Hello']],
    'betas' => $betas,
]);
```